The `external_key_id` argument of the Anthropic Terraform provider's `anthropic_workspace` resource, which names the customer-managed encryption key (CMEK) configuration for a Workspace, is write-once. After a key is attached, it cannot be detached or replaced, and a Terraform plan that changes the value fails. Key material is rotated by rotating the underlying key on the cloud KMS (key management service), while `external_key_id` itself stays the same.